A Claude API key can act as the inference credential in self-hosted Claude Managed Agents. In that role the server holds it and uses it to authenticate its model calls to the inference provider, which by default is the Claude API. Requests that applications make to your server are a separate matter, and the server API key authenticates those.